An agent built on the Claude API seems silent between tool calls, and its developer wants to show the notes Claude writes there, on the models that write them. Those are progress updates: the `display` value in `thinking` is `"updates"`, and the request needs the beta `thinking-display-updates-2026-08-18`. A different goal, showing what Claude is working on in a streaming request, calls for thinking titles. For that, `display` is `"titles"` and the required beta is `thinking-display-titles-2026-12-01`.